Every Monday, a museum archivist's cataloguing agent starts from nothing and re-reads the same donor letters it processed on Friday. Rafael, who built it on the Claude API, wants Friday's conclusions to carry over.

That is cross-session persistence, the problem the memory tool (`memory_20250818`) solves. It operates on external storage rather than on the context window, so notes the agent writes to `/memories` are available in later windows. In a Claude Cookbook research demo from March 20, 2026, a follow-up session made 4 file reads with saved notes and 8 without them.

Rafael should weigh two costs. Each read and write is a tool call, which adds overhead. Memory is also only as good as what the agent chose to save, so sparse notes would send Monday's session back to the letters. The tool does nothing for context growth within a single session; compaction and tool-result clearing handle that.